**Adding and listing federation issuers in the Claude API**

With an OAuth access token that has the `org:admin` scope, a caller can add a federation issuer in the Claude API by sending:

```
POST /v1/organizations/federation_issuers
```

The existing issuers are returned by a `GET` to that path, under the same token requirement:

```
GET /v1/organizations/federation_issuers
```

An Admin API key will not serve for either beta call. Their names are Create Federation Issuer and List Federation Issuers.